A physician joining a trial as a sub-investigator assumes that only the lead doctor must declare money ties. The site administrator hands him a form anyway.

The conflict of interest policy that Anthropic's clinical-trial-protocol skill (anthropics/healthcare repository) drafts explains why. It follows 21 CFR Part 54, Financial Disclosure by Clinical Investigators, and states that all investigators and sub-investigators disclose financial interests.

The process has four steps. Investigators complete a financial disclosure form annually and at study completion. They submit the form to the sponsor. The sponsor maintains the disclosure records. The sponsor then submits them to FDA with the marketing application. Under this wording the physician completes the form, repeats it each year and again when the study ends, and sends it to the sponsor, which handles the FDA submission.